**Q: I've just added the Monta plugin to Claude and honestly have no idea what to ask it first. Is there somewhere I can see what it's able to do?**

The plugin has a command for this:

```
/help
```

In the Monta plugin, which operates EV charging infrastructure through the Monta API, `/help` shows what the plugin can do. The capabilities are grouped by area, and example prompts come with them, which gives you wording to start from. It is one of six commands, the others being `/charge-point`, `/charge-points`, `/charger-report`, `/charges` and `/diagnose`. The Claude marketplace listing also says to run `/monta:setup` after installing.